Section 5.2 of the NIH-FDA Phase 2/3 clinical trial protocol template offers an eight-item example exclusion list, to be customized as needed. The items are current use of disallowed concomitant medications; presence of specific devices (e.g., a cardiac pacemaker); pregnancy or lactation; known allergic reactions to components of the study intervention; febrile illness; treatment with another investigational drug or other intervention; current smoking or tobacco use; and any physical or psychological condition, diagnosis or physical exam finding that precludes participation. The febrile illness, investigational treatment and tobacco items each take a time frame that the writer specifies. Anthropic's clinical-trial-protocol skill in anthropics/healthcare includes the template.